**Q: What are the stages in single-agent-loop, and where do they live?**

Anthropic's single-agent-loop skill (in the anthropics/single-agent-loop-kit repository) has six steps for moving a multi-agent system toward one agent loop, each in its own file:

| Step | File |
| --- | --- |
| 0. Audit | `steps/00-audit.md` |
| 1. Baseline | `steps/01-baseline.md` |
| 2. Merge | `steps/02-merge.md` |
| 3. Fold | `steps/03-fold.md` |
| 4. Keep as a tool | `steps/04-as-tool.md` |
| 5. Upkeep | `steps/05-upkeep.md` |

Steps 2 to 4 repeat, once per row of the plan, so merging, folding and tool conversion can each come up several times in one migration. The skill tells Claude to read only the file for the step it is currently on.